Reading the Activity Feed of the Compliance API with a key from Claude Console depends on doing two things in order. First the Compliance API must be enabled for the organization, and then an organization admin creates the key. Creation during enablement is the condition for receiving the `read:compliance_activities` scope. The key type involved is the Console Admin API key.